Lena pushes every app setting to her company's computers from a device management tool, including the settings for Claude Desktop on third-party inference. The data team wants BigQuery in Claude, and the instructions they forwarded describe clicking through a web console that she doesn't use for configuration.

Organizations that manage Claude Desktop configuration through MDM or a bootstrap server instead of the Enterprise Admin Console add Google's BigQuery MCP server as an entry in `managedMcpServers`. The entry is equivalent to the console form:

```json
{
  "name": "BigQuery",
  "transport": "http",
  "url": "https://bigquery.googleapis.com/mcp",
  "oauth": {
    "clientId": "CLIENT_ID.apps.googleusercontent.com",
    "clientSecret": "GOCSPX-YOUR_CLIENT_SECRET",
    "authorizationServer": ["https://accounts.google.com"]
  }
}
```

Lena replaces the two placeholders with the ID and secret of a **Desktop app** OAuth client from the company's Google Cloud project. The secret is required, and `authorizationServer` is an array.